# Review: a teammate's checklist for worktree sessions in Claude Desktop

A developer drafted this checklist for the Code tab of Claude Desktop, where a worktree is an isolated Git copy of the project.

```text
1. Start a session; Desktop isolates Git projects automatically.
2. Add a common prefix to each worktree branch by hand.
3. Our stdio MCP servers will run inside the worktree.
4. Archive the session whenever; nothing is lost.
```

**Line 1 is wrong.** **Worktree** is off by default, and Claude then works in the project folder itself. For a Git repository, turn it on before starting the session.

**Line 2 is unnecessary.** Set **Branch prefix** in **Settings > Code** or **Settings > Claude Code**. Desktop prepends that value to the name of every worktree branch, which keeps Claude-created branches organized.

**Line 3 isn't reliable.** With **Worktree** enabled in Desktop, stdio MCP servers start in the main checkout, apart from some sessions such as an SSH session opened on a repository subfolder. If the servers must run in a worktree, launch Claude Code from the terminal:

```bash
claude --worktree
```

**Line 4 is risky.** Work in a session's worktree can be lost on archiving. If Desktop asks about uncommitted changes, **Archive anyway** discards them, so cancel and commit what matters. Copy Git-ignored files you need to a folder outside the worktree. After saving, hover over the session in the sidebar, open its menu, and choose **Archive** to move it to your archived sessions.